During a Code session in Claude Desktop on third-party (3P), a data engineer asks Claude to open a config file on her desktop, and Claude's file tool can't open it. She switches to the Claude tab and finds that she can't attach the desktop folder there either. Her administrator set the managed `allowedWorkspaceFolders` list to a single root:

```json
["~/Documents/Claude"]
```

Folders outside the allowed roots can't be attached in the Claude tab. In Code sessions, Claude's file tools can't open files outside the roots, with two exceptions: plugin files and, in a local session, Claude Code's own plan files. She can copy the config file into `~/Documents/Claude`, or ask the administrator to list another folder. The limit in Code sessions concerns file tools; shell commands are confined only by the Code sandbox, where it applies.